Imagine a company that expects to need 1,200 separate cron schedules for its agents. That plan goes past what Claude Managed Agents supports for one organization, which is a maximum of 1,000 scheduled deployments (a beta feature in which agents start their own sessions on a recurring cadence). The company's next move would be to ask Anthropic support about going higher.